Style errors keep slipping into Grace's front-end project because she forgets to ask Claude Code to run the linter, the tool that flags style and code problems, after edits. She has a sticky note on her monitor as a reminder, and she is thinking of writing the step up as a skill.

A hook is the better fit. Hooks in Claude Code fire on events, and a hook can run a linter every time Claude saves a file. Hooks are the right choice over skills for operations that should run on every file save, for validation before specific tool calls, and for automated side effects of Claude's actions.

Skills are request-driven: they activate based on what the user is asking, and a file save is an event rather than a request. Grace sets up linting as a hook triggered by file saves.